**Routing Guide: Which Marketing Tasks Gradial Sends to Claude**

Gradial is a multi-model platform, so the choice of model is made task by task. Its orchestration engine, in place since launch, picks the best-fit model for each customer's context. The points below follow Anthropic's case study on Gradial's use of Claude Opus 4.7.

**Start from the problem.** Co-founder Anish Chadalavada said enterprise marketing teams "don't have a creation problem" and instead "have an execution problem." In his view, existing software tools don't understand or integrate with the workflow context needed to solve it.

**Identify the job.** Marketers assign tasks such as these:

- Building a landing page from a Figma file
- Executing a content update from a Jira ticket
- Creating page variants for experimentation

**Split it.** The engine breaks each assignment into subtasks before routing them.

**Match the need to a model.**

| What the subtask needs | How Gradial handles it |
|---|---|
| Detailed instruction-following | Often handled by Claude, for example authoring content into specific CMS components within governance constraints and design system specifications |
| Speed | Routed to the best-fit model for that customer |
| Memory | Routed to the best-fit model for that customer |

**Watch for combined demands.** The hardest tasks for Gradial to orchestrate were those that required precise handling of conditional instructions, governance maintained across long workflows, and authoring within complex design systems simultaneously.

**A reported result.** Bulk component updates show what this execution approach produced. Such operations used to take 300+ hours, and the case study reports that they could be done in less than 10 hours, with perfect accuracy.